**Tips for exploring a new codebase in Claude Code**

Claude Code's advice for exploring a new codebase is to go from broad to narrow: ask general questions first, then focus on specific areas. A session might open with "give me an overview of this codebase" and later move to "how is authentication handled?". Two other requests are worth making along the way. Ask about the coding conventions and patterns the project uses, and request a glossary of project-specific terms.